**I always figured a missing `version` in a coordinator's agent list means "leave this one as is." True?**

It means something different. When you update a coordinator in Claude Managed Agents on Amazon Bedrock (beta), an entry with no `version` (C#, Go: `Version`) moves to that agent's latest version.

Say the coordinator lists a planner, a reviewer and a writer, and you're updating it to pick up the writer's new approval policy. If you resend the planner and reviewer without `version`, both move to their latest versions. To hold them where they are, read the coordinator first and resend those entries with their current `version`. The update replaces the whole list, so all three agents have to be in it.